**What the shape of a model ID changes on a self-hosted Claude Managed Agents server**

The `models.settings` key adjusts the server's built-in model catalog. It is keyed by model ID, is set only in the settings file, and has no default. An entry either modifies a catalog model or adds a new one, and how much you must write depends on the ID.

| Kind of ID | `fast_supported` | `max_tokens` when omitted |
| --- | --- | --- |
| Already in the catalog | Optional; keeps its built-in value | Keeps its built-in value |
| Added, a known ID plus a hyphen and more text | Not required | The `64000` default doesn't apply |
| Added, any other ID | Required | `64000` |

`fast_supported` declares whether the model accepts `speed: "fast"`, and its neighbor `inference_geo_supported` declares whether it accepts `inference_geo`. `max_tokens` is sent as the `max_tokens` value of every model call and can't be higher than the model's output limit.

Pricing follows a similar test. When an ID that you added or mapped doesn't start with a known model's ID, give it a price, because a session with any unpriced model can't be given a budget.

An unrelated name such as `acme-sonnet` falls in the last row and needs a price too. If its output limit were 32,000 tokens, the `64000` default would be too high, so the entry sets a lower value:

```yaml
models:
  settings:
    acme-sonnet:
      fast_supported: false
      inference_geo_supported: false
      max_tokens: 32000
pricing:
  models:
    acme-sonnet:
      input: "3"
      output: "15"
```